For long documents, the Claude Cookbook guide "Summarization with Claude" (August 2024) recommends implementing effective, advanced strategies. Handling documents that go beyond typical token limits is one of the guide's key topics. Among its steps for iterative improvement, it suggests experimenting with different chunking strategies, where chunking means splitting a document into smaller pieces. Its recorded evaluation of Claude 3.5 Sonnet and Claude 3 Haiku included a prompt for this case named `summarize_long_document`.